# Skills in Claude Code: context, hooks and tool grants

Claude learns which skills are available in a Claude Code session from a skill list. A skill may also register hooks, each selected by a matcher, and may name tools in `allowed-tools`. Claude Code 2.1.304, dated October 19, 2026, adjusted each of these parts.

## The skill list

Compaction condenses a conversation into a summary. Starting with 2.1.304, Claude Code sent Claude the skill list again once a compaction finished. The `/reload-skills` command became narrower in the same release: it sent only the skills that were new or had changed.

## Limits on skill hooks

The release set a per-session cap that is counted by source. A source is a repo, your own folder, or a plugin.

| Limit per source, per session | Maximum |
|---|---|
| Hooks registered | 1,024 |
| Matcher characters | 16,384 |

All the skills of one source share these allowances, so a plugin with many skills draws on a single pool.

## Hooks and `allowed-tools` under a plugin-only policy

A policy can allow hooks from plugins only. Under such a policy, 2.1.304 tied a skill's tool grant to its hooks: when a skill used in the main conversation had its hooks kept out, it no longer received its `allowed-tools` either.

## The `/claude-api` skill

One individual skill was also revised. On Claude Platform on AWS, `/claude-api` was updated to work through the `ant` CLI, replacing its earlier fallback to the SDK or curl.